The built-in browser in Claude Cowork and the Claude in Chrome extension are the two ways Claude can use the web, and Anthropic assigns them different jobs. The built-in browser is for handing web tasks to Claude while the user keeps working, such as gathering research for a report or collecting the month's invoices from a vendor portal. Claude in Chrome is for the page the user already has open, with accounts already signed in: updating a CRM, working through an inbox, or editing the document in front of them.